**Are OAuth scopes in `ant` set per command, per token or per profile? Trying to get the mental model right.**

They belong to the profile. The Anthropic CLI requests a scope set (the permissions the token asks for) when you run `ant auth login`, where `--scope` controls the request. That set persists on the profile and rides on every token the profile mints afterwards. To see what the active token carries, run `ant auth status`.

`scope` is also a config key that `ant profile set` can edit, but the edit alone changes nothing. Like other config edits, it takes effect only after a fresh login under that profile:

```sh
ant auth login --profile <name>
ant auth status
```

Until you log in again, the already-issued credentials keep the scopes they were issued with.